Each listing on a used car auction site combines a seller's write-up, photos, a scanned inspection table, and a walkaround clip. Search covers only the write-up, so buyers miss anything that appears solely in the pictures or footage.

Multimodal embeddings turn mixed content into vectors for similarity search. Claude Platform has no Anthropic-made embedding model, and Voyage AI by MongoDB offers two multimodal ones, each with a 32,000-token context length. They are called with `multimodal_embed()` instead of the `embed()` used for text models.

`voyage-multimodal-3.5` vectorizes interleaved text, images, and videos, and supports 256, 512, 1024 (default), or 2048 dimensions. The previous generation, `voyage-multimodal-3`, vectorizes interleaved text and content-rich images such as screenshots of PDFs, slides, tables, and figures, with 1024 dimensions only. Since the listings include walkaround clips, `voyage-multimodal-3.5` is the fit, being the one with video support.